**PR Steward and the ruleset bypass list**

PR Steward, the Claude feature that pushes commits to pull requests, is set up after GitHub branch rules that require reviews are in place, and checking the ruleset's bypass list is part of adding those rules. Keep the Claude GitHub App off that list. On GitHub Enterprise Server, the app to keep off is the one that the organization created. If PR Steward runs in a self-hosted environment, keep the runner's git identity off the list as well.